Priya builds an invoicing service in Ruby and asks Claude for replies in a fixed JSON shape. She describes that shape with a Ruby class called `Invoice`, and while debugging she wants to know exactly which schema goes out with her request.

Version 2.21.0 of the Anthropic Ruby SDK (anthropic-sdk-ruby), released on 2026-12-14, made this easy to check. A model class is a Ruby class that the SDK converts to a JSON schema for the output. When one is given as `output_config[:format]`, or as the deprecated `output_format`, the schema sent became exactly what `Model.to_json_schema` returns. On that version, Priya can print it:

```ruby
puts Invoice.to_json_schema
```

If her class overrides `to_json_schema`, the release sends the override's result as returned. The override therefore has to produce the schema in the form she wants sent.